`instagram-insights-audit` is a skill in the Instagram Insights – Automations.app plugin, available through the Claude marketplace. The plugin's listing states that it audits the analytics of an Instagram professional account in four areas: reach, engagement, content performance and follower growth. It belongs to a set of nine read-only skills that use authorized exports or data already available in the user's host.